# Code review: telemetry health check on Claude Platform on AWS

A teammate submitted a script to monitor span delivery for a telemetry destination. The team runs on Claude Platform on AWS and calls Retrieve a Telemetry Destination, one of the Claude API's beta organization endpoints.

**Submitted:**

```bash
curl https://aws-external-anthropic.$AWS_REGION.api.aws/v1/organizations/telemetry_destinations/$DESTINATION_ID \
    -H 'anthropic-version: 2026-10-21' \
    -H "Authorization: Bearer $ANTHROPIC_API_KEY"
```

**Comment 1, authentication.** The host is right for AWS, but the bearer API key belongs to the direct `api.anthropic.com` request. On Claude Platform on AWS, sign with SigV4, supply the access key pair through `--user`, and add the session token and workspace ID headers.

**Revised:**

```bash
curl https://aws-external-anthropic.$AWS_REGION.api.aws/v1/organizations/telemetry_destinations/$DESTINATION_ID \
    -H 'anthropic-version: 2026-10-21' \
    --aws-sigv4 "aws:amz:$AWS_REGION:aws-external-anthropic" \
    --user "$AWS_ACCESS_KEY_ID:$AWS_SECRET_ACCESS_KEY" \
    -H "x-amz-security-token: $AWS_SESSION_TOKEN" \
    -H "anthropic-workspace-id: $ANTHROPIC_AWS_WORKSPACE_ID"
```

**Comment 2, optional headers.** Keeping `anthropic-version: 2026-10-21` is fine; that string header is optional for this endpoint. The author asked whether `anthropic-beta` must be added. It is also optional, and when sent it holds an array of AnthropicBeta values.

**Comment 3, what comes back.** Expect a `BetaTelemetryDestination` object. It describes an OpenTelemetry destination as a whole: the OTLP/HTTP endpoint, the headers attached to each delivery, the content of the exported spans, and the workspaces in scope. A health check needs only part of that.

**Comment 4, the fields to parse.** The latest delivery outcomes are nested rather than top-level. Read `delivery_health.traces.last_error`, `delivery_health.traces.last_error_at`, and `delivery_health.traces.last_success_at`.